In the logs of a ski resort's planning assistant, Claude writes "The snowfall model is still running" and stops. The developer searches the reply for something to respond to and finds only text.

This is a normal reply with async tools on the Claude Messages API, where the application answered the slow call with a `tool_result` marked `"status": "running"`. When Claude ends its turn during such a call, the response has a `stop_reason` of `end_turn` and holds no tool call. Even `wait`, the tool that Claude otherwise calls when it has nothing to do until a result arrives, is absent.

The application therefore has nothing to answer yet, but the work isn't over. When the snowfall model finishes, it sends a new `user` message with a `tool_result` that carries the original `tool_use_id`. A loop that quits at `end_turn` never delivers it.